**`401`, `403` and tool errors on an MCP server**

`401` is the answer to a missing or invalid token, and `403` to a missing scope, on an MCP server that a self-hosted Claude Managed Agents deployment calls with tokens from workload authorization grants. Once a tool has started, the server reports any failure as a tool error instead. If it doesn't, the deployment can send the request again, and the tool runs twice.